**Q: I'm new to all this. Claude's tax notes mention a 1099-K from Square. Is that something about my contractors?**

That form concerns your own business. The tax-season-organizer skill in Anthropic's Small Business plugin notes that Square, like PayPal and Stripe, issues a 1099-K to the business for card receipts above the threshold. It is the business's own income reporting, not a contractor's.

The skill has Claude note it for your accountant for a specific reason: the gross receipts on the tax return should reconcile to what the payment processors show. It is a separate matter from the 1099-NEC list of contractors, to which Square contributes nothing in this skill.